**Existing agent, Bedrock. What's the procedure for switching it to manual approval?**

For Claude Managed Agents on Amazon Bedrock (beta), start with a read, update and verify cycle:

1. Read the agent. Update it with `{"type": "always_ask"}`, the policy that makes each call wait for approval, on the toolset's `default_config.permission_policy` and on each `configs` entry (per-tool setting) showing another policy.
2. Read the agent again. Should any entry still show a different policy, send another update with `{"type": "always_ask"}` on that entry.

Both updates replace `tools`, so include everything there that you want to retain. Afterward, the change still has to reach coordinators that list this agent and new sessions that name older versions or override tools. Existing sessions must be archived and replaced.